**Could I swap `aws:SourceArn` for `aws:SourceAccount` in my Claude Platform on AWS KMS key policy? Seems shorter and equivalent.**

They aren't interchangeable here. When Anthropic calls your customer-managed encryption key (CMEK), it sends only the source ARN, so `aws:SourceAccount` must not go in the policy, as a replacement or as an extra.

`aws:SourceArn` has to stay on both service principal statements, the one for encryption and decryption and the one for `kms:DescribeKey`:

```json
"ArnLike": {
  "aws:SourceArn": "arn:aws:aws-external-anthropic:*:<AWS_ACCOUNT_ID>:workspace/*"
}
```

Every organization on Claude Platform on AWS shares `aws-external-anthropic.amazonaws.com`, and this condition is what limits that principal to workspaces in your organization's AWS account.